**Q: Integrations always break eventually. Does the Claude for Manufacturing custom-connector skill warn you how, or do you find out the hard way?**

It is written to warn you. Among the skill's outputs is a failure-mode note covering three things: how the connection breaks, what it looks like when it does, and who fixes it. The skill instructs Claude to say this up front, while the customer is still paying attention, so that a failure mode is never discovered for the first time in production. Its examples include token expiry and the renewal path, unannounced vendor API changes, rate limits, schema drift at Tier 4 (read-only database view) and task limits at Tier 5 (Zapier bridge).